To narrow what Claude can call in Google Cloud from a Slack channel, an analytics engineer typed `/storage/` as the permitted path. It looked tidy, but a reviewer flagged it as too broad.

The reviewer is right. This field is **Path prefixes**, in the **Edit connection** dialog of a Google Cloud connection under Claude Tag's federated agent access. A Google service's Model Context Protocol (MCP) endpoint, where Claude could call tools, can share a host with its REST API, and a short prefix such as `/storage/` can cover that endpoint too. Including the API version avoids this, as in `/storage/v1/` or `/bigquery/v2/`.

Uploads and downloads use paths of their own, so the engineer lists those as well if Claude needs them. Examples:

```
/upload/storage/v1/
/download/storage/v1/
/resumable/upload/bigquery/v2/
```